The Usage and Cost Analytics API reports measured token and dollar figures for a Claude API organization, but it does not replace a reading of the application's code. No usage report can show structural facts about how requests are built, such as whether a timestamp is interpolated into the system prompt or a manual is inlined into every request. A cost profile therefore examines the request-building code even when the reports are available.